Breaking changes that force a configuration update are possible for anyone who manages Anthropic resources with Terraform, Anthropic says, because the Anthropic Terraform provider is pre-release software in public beta. Two sets of terms cover its use: the user's agreement with Anthropic (the Commercial Terms of Service, for example) and the Beta Services section of the Service Specific Terms. To report a bug or request a feature, a user files an issue in the GitHub repository anthropics/terraform-provider-anthropic.